Two colleagues in the same Claude Enterprise organization can open the plugin catalog and see different lists. Whatever has been assigned to a person's group follows them into chat, Cowork and any Claude Code session that is signed in with that same Claude account. The difference between their catalogs can come from an admin, who on Enterprise plans is able to customize which plugins are available to each group.